Players of a text adventure game exchange hundreds of turns with a narrator powered by the Claude API. The developer is weighing whether to let Anthropic hold the running story and first wants to know where it would live and for how long.

Message threads (`/v1/messages` with `thread`) hold a conversation along with its system prompt and tools. These contents are kept in memory, encrypted under a server-managed key and never written to durable storage. They are deleted no more than 1 hour after the thread's last use, so a story that should survive overnight has to be saved by the game itself.

Threads are eligible for neither zero data retention (ZDR, whether Legacy ZDR or the beta EFS ZDR) nor HIPAA readiness. Using them does not affect your use of other ZDR-eligible features.